An IT administrator at a logistics company has everyone using six-digit codes from a phone app, with a tap-to-approve prompt as backup. She assumes this counts as the strongest kind of two-step login when her team applies for approved cyber work with Claude.

Anthropic's Cyber Verification Program defines phishing-resistant multi-factor authentication more narrowly. Three methods qualify: a FIDO2/WebAuthn security key, a passkey (kept on the device or in a password manager), or a smartcard/PIV. The definition is consistent with the CISA fact sheet "Implementing Phishing-Resistant MFA" and NIST SP 800-63B-4. Authenticator-app codes and push approvals, the two methods her team uses, do not qualify, and neither do SMS, voice, or emailed codes. Red Team Access requires phishing-resistant MFA from the time of access, while Defense Access requires it by December 15, 2026.